A platform developer adds her team's local ticket-lookup tool to the managed MCP servers in the Enterprise Admin Console, but Claude Desktop never starts it on the laptops. They run the console's configuration and still carry a managed profile (a macOS configuration profile, Windows registry policy, or Linux managed settings file) with `isLocalDevMcpEnabled` set to `false`.

With that value in the profile, the app starts a local (stdio) server from the console's managed MCP servers only if the profile's own `managedMcpServers` lists a local (stdio) server of the same name. It then uses the profile's command, arguments, and environment.

To get the tool running while keeping that value, she adds a local (stdio) entry with the identical name to `managedMcpServers` in the profile. Later changes to the command, arguments, or environment belong in the profile's entry too.